While rewiring a data pipeline, Mei swapped two file variables, and her Claude Code step now fails with `stream-json input carried over 256M characters with no newline`. Her own messages are tiny, so the size in the error puzzles her.

The step runs `claude -p --input-format stream-json`. With that flag, Claude Code expects every message on stdin to be a single JSON line that ends in a newline. Input that runs past 268,435,456 characters without one usually isn't coming from a stream-json producer at all. Typical culprits are a binary file or plain log output piped in by accident.

Mei's first move is to check what is actually connected to stdin. If the swapped variable points at an archive or a log, restoring the right producer fixes it. If the producer is correct, she should confirm that it terminates each message with a newline and that no single message exceeds the budget.